A landlord's statement that he would call ICE raises housing, immigration and possible retaliation issues at once in Anthropic's legal-clinic plugin. Other remarks work similarly: money taken from a paycheck points to garnishment, where consumer and employment law overlap; being unable to work after an injury suggests a possible benefits or disability claim; threats from a partner signal domestic violence, family law or a protective order even during a consumer intake; and worry over immigration status is an immigration issue even during a housing intake. Claude is told to listen for these cues in Step 3 of the `/legal-clinic:client-intake` skill.